**Q: Which Compliance API scope gets me session transcripts? Is there a dedicated one?**

Session transcripts come under `read:compliance_user_data` on an Enterprise Admin API key, a scope that covers several record types at once. Besides transcripts, a key with it reads chats, files, projects, and artifacts. It also reads organization users, group members, and user preferences, with user preferences being in beta. Selecting the scope for transcripts therefore grants all of those reads too. It is a read scope, and deletion is handled separately by `delete:compliance_user_data`. As with every Compliance API scope, it functions only while the Compliance API is on.